**`improvement_suggestions` in skill-creator's `analysis.json`**

`improvement_suggestions` is an array of objects in `analysis.json`, the post-hoc analyzer's output in the skill-creator plugin (anthropics/claude-plugins-official). Every object has four fields: `priority`, with a value such as "high"; `category`, with a value such as "instructions"; `suggestion`; and `expected_impact`. The schema's sample proposes swapping a vague instruction for explicit steps in order to eliminate ambiguity:

```json
"improvement_suggestions": [
  {
    "priority": "high",
    "category": "instructions",
    "suggestion": "Replace 'process the document appropriately' with explicit steps",
    "expected_impact": "Would eliminate ambiguity that caused inconsistent behavior"
  }
]
```